An agricultural cooperative has a parent organization with several organizations beneath it. Only the seed-lab organization adopted Anthropic's safeguards, for an internal trial-report writer. Its developer gets two questions: can the activity recording be paused, and has it reached the other branches?

The recording comes from the Compliance API, which turns on and starts recording activity when the terms for Enterprise Frontier Safeguards (EFS, in beta) are accepted, here on Claude Models on Google Cloud (Anthropic managed). In a Claude Console organization that has EFS, nobody on the team can turn the Compliance API off themselves.

Having a parent doesn't extend it: the Compliance API doesn't spread to the parent organization or to the other organizations under that parent. A separate route does exist, though. Any eligible organization linked to the same Verification Portal profile can get the Compliance API too.